`builtinToolPolicy` is the Claude Desktop on third-party (3P) setting in which an administrator can put an approval step in front of Web Fetch, the built-in tool that retrieves the contents of a specific URL. With `WebFetch` set to `"ask"` in that key, every fetch that Claude makes in a Code session requires approval. The entry isn't limited to Code sessions, because it takes effect in the Claude tab as well.